**`Nearly out of inodes:`**

This Claude Code message follows a command that ran and exited with a nonzero code, and it names Claude Code's temporary directory. The fix is to delete many files on the volume holding that directory. Every file uses exactly one inode no matter how large it is, which makes the number of files you remove the thing that counts, not their size. When you have cleared them, have Claude run the command again.